**Where `<plugin>:<name>` entries in `/output-style` come from**

An entry in Claude Code's `/output-style` picker with the form `<plugin>:<name>` was supplied by a plugin, and the prefix identifies which one. Behind it is a Markdown file in the custom output style format, whose frontmatter has a `name` and a `description`. Plugin authors normally save that file as `output-styles/<name>.md`, where a folder scan picks it up. If the plugin's manifest sets `outputStyles`, Claude Code uses that key in place of the scan.